**Letting members tag work outside projects**

Before members can put a tag such as a cost code on chats and sessions outside claude.ai projects, an owner has to allow it for that tag. The owner opens claude.ai/admin-settings/tags, the tags page, and chooses either **Optional** or **Required** for the tag's **Chats and sessions** setting. Work tagged afterward can be counted in Usage and Cost Analytics API reports that include chat and session tags, a beta feature for eligible Claude Enterprise organizations.